**Which tabs does the Excel model need?**

For Task 2 (Financial Modeling) of the initiating-coverage skill in Anthropic's anthropics/financial-services repository, the completeness standard requires all 6 essential tabs: Revenue Model, Income Statement, Cash Flow Statement, Balance Sheet, Scenarios and DCF Inputs. The DCF Inputs tab prepares the inputs for valuation in Task 3. Having the tabs is not enough on its own. The standard also asks for a full cash flow statement and balance sheet with all line items, and for complete Bull/Base/Bear scenarios, meaning the optimistic but achievable case, the most likely case and the downside case.